The `/claude-api` command in Claude Code can set up customer-managed encryption keys (CMEK) with AWS KMS. The prompt to enter is:

```text
/claude-api help me configure a customer-managed encryption key with AWS KMS
```

CMEK with AWS KMS involves creating an AWS KMS key, giving Anthropic access to it, and putting it to use in Claude Platform or Claude Enterprise. The command asks Claude Code to set up that feature on the user's behalf.